**Q: Half our company builds on the Claude API and the other half uses Claude Enterprise. I thought bring-your-own-key on Azure was only for developer accounts. True?**

No. Customer-managed encryption keys (CMEK), meaning a key that your organization holds in its own vault, can be backed by Azure Key Vault on both Claude Platform and Claude Enterprise. The setup has the same three parts for either product:

1. Create a key in your own Azure Key Vault.
2. Give Anthropic access to that key.
3. Put the key to use in Claude.

The Claude role differs by product: Organization Admin on Claude Platform, and Owner or Primary Owner on Claude Enterprise. Enterprise teams should also find out beforehand which features turn off or change under CMEK.